**Reading a child organization's connector requests**

A parent organization can read the claude.ai connector directory requests of one of its child organizations through the Claude API's Connectors API, a beta limited to Claude Enterprise. This needs a key created for all of the parent's linked organizations, with the `read:compliance_org_data` or `read:org_audit` scope. The child is given by UUID or `org_`-prefixed ID in the `organization_id` query parameter of List Connector Requests. Other keys are limited to naming their own organization there. For a key that has no organization of its own, `organization_id` is required on every call.